`/crew dismiss` is the comment command that sets a finding aside in the pull request review crew, the `pr-review-crew` quickstart in anthropics/claude-quickstarts. The comment's first line holds the command and the finding's name, followed by a reason:

```
/crew dismiss B2
```

It works for anyone with write, maintain or admin access to the repository, as GitHub reports that access, and the pull request's author is allowed to use it. Bots cannot dismiss a finding, and neither can people whose access is only read or triage.